Calling a code path "very complex" gives a reader nothing to check, while a description such as "complexity 41 across 212 lines with 9 allocation sites" does. Figures like these are counted by reading the code with the text tools permitted in SKILL.md, without running any complexity tool, and the method behind each measure is stated. A measure unsuited to the language or format is marked n/a, never given a made-up value. These rules form step 5, measuring sensitivity and complexity, of the early reachability audit in the Claude Security plugin's attack-surface-analysis skill.